**Decision guide: is Teaching AI Fluency the right Claude Academy course for you?**

Teaching AI Fluency is a Claude Academy course that prepares academic faculty and instructional designers to teach AI fluency and to assess it in instructor-led settings. It takes the 4D AI Fluency Framework as its base and adds strategies for assessment, for assignment design, and for applying the framework within a particular discipline. Three questions help you decide whether to enroll now.

*What is your role?* The intended participants are faculty, instructional designers, and educational leaders. If you hold one of these roles, the course was written for you.

*What do you want to change?* Choose this course if the goal concerns your own educational practice. Participants learn to treat AI as a thinking partner while they improve course design, produce coherent learning materials, and develop authentic assessments. They also learn to model responsible AI collaboration for their students. The question that the course sets out to answer is a personal one: "how can I apply this framework to my personal teaching practice?"

*How well do you know the framework?* Foundational AI Fluency concepts get only light coverage here. An earlier course, AI Fluency: Framework & Foundations, is the one to complete first for deeper understanding. The two are closely related, because feedback and questions that arose from the earlier course helped shape Teaching AI Fluency.

| Your situation | Next step |
|---|---|
| You teach or design instruction and have finished AI Fluency: Framework & Foundations | Start Teaching AI Fluency |
| You teach or design instruction but the 4D Framework is new to you | Complete AI Fluency: Framework & Foundations, then take Teaching AI Fluency |